An auction house's lot description writer got quicker after several adjustments to its Claude API requests, and the finance manager asks what each one contributes and what each one costs. A measured latency search, the staged method for weighing many speed changes on an eval, answers with a share per kept change. To get one, switch off that single change, leave the rest of the chosen setup alone, and record three movements: seconds, quality and cost per task. A change might save time while adding cost, and the share puts both on view. The manager should not expect the shares to add up to the setup's whole gain. Changes interact, so the separate figures can differ from the total without any of them being mistaken.